Because webinars follow a calendar, their repurposed drafts can be set to arrive the next morning with no manual run. Claude Cowork can, for instance, run a saved custom skill such as `/repurpose-webinar` each Friday at 9am on the newest transcript in the Webinars folder and put the drafts in that webinar's folder. Claude can reach a local folder during the run only if the computer is on and awake and the Claude desktop app is open. This setup is a scheduled task, made by asking Claude or through Scheduled in the sidebar.